**Q: Full tool list for the AWS Marketplace plugin for Claude?**

The AWS Marketplace plugin's listing in the Claude marketplace on claude.com shows 11 tools, in this order:

1. `ask_aws_marketplace`
2. `generate_aws_marketplace_file_upload_url`
3. `get_aws_marketplace_uploaded_files`
4. `delete_aws_marketplace_uploaded_file`
5. `get_aws_marketplace_recommendations_report`
6. `get_aws_marketplace_comparisons_report`
7. `get_aws_marketplace_evaluation_report`
8. `delete_aws_marketplace_conversation`
9. `get_aws_marketplace_solution`
10. `get_aws_marketplace_related_solutions`
11. `search_aws_marketplace_solutions`

Every name contains `aws_marketplace`. Six of them begin with `get_`, two begin with `delete_`, and the other three begin with `ask_`, `generate_` and `search_`.